A Zoom Video SDK application on Linux learns that users joined or left through `onUserJoin` and `onUserLeave`, which pass an `IZoomVideoSDKUserHelper*` along with an `IVideoSDKVector<IZoomVideoSDKUser*>*` list. It learns that the session was joined or left through `onSessionJoin()` and `onSessionLeave()`, and that an error occurred through `onError`. The Zoom plugin's Linux architecture guide places all five callbacks on the main event interface, `IZoomVideoSDKDelegate`.

```cpp
virtual void onUserJoin(IZoomVideoSDKUserHelper*, IVideoSDKVector<IZoomVideoSDKUser*>*) override { /* Users joined */ }
virtual void onError(ZoomVideoSDKErrors errorCode, int detailErrorCode) override { /* Error occurred */ }
```